**Questions and answers about Claude Code's browser tools**

*What in Claude Code can fill out a form or read console logs in a real browser?*
The Chrome integration does. Claude Code connects to the Claude in Chrome browser extension, and Claude can then test web apps, debug using console logs, automate form filling, and extract data from web pages. It needs a direct Anthropic plan (Pro, Max, Ultra, Team, or Enterprise) and a sign-in with `/login`.

*Is it only for the terminal?*
No. Both the Claude Code CLI and the Claude Code VS Code extension offer browser automation.

*My company gives me Claude only through Amazon Bedrock. Does it work?*
Third-party providers such as Amazon Bedrock, Google Cloud's Agent Platform, and Microsoft Foundry aren't supported for Chrome integration. Someone whose access to Claude comes exclusively through one of them needs a separate claude.ai account.

*What happens after I choose "Install extension"?*
That option belongs to the prompt titled "Claude wants to use your browser", shown when a task needs the browser and Claude Code doesn't detect the extension. It opens the install page for Claude in Chrome in your browser and starts a guided setup. Once the extension is added and connects, select "Continue with browser tools" so that Claude picks the task back up in the browser.

*I skipped the prompt. How do I set up browser tools afterward?*
Add the Claude in Chrome extension (version 1.0.36 or later), then run this in your shell:

```bash
claude --chrome
```